# Worked example: inspecting a deployment run on Google Cloud

An engineer uses Claude Managed Agents on Google Cloud (Anthropic managed) and wants details about one execution of a deployment. The beta Get Deployment Run endpoint supplies them as a `BetaManagedAgentsDeploymentRun` object, an append-only, persistent record that covers a single execution.

## The request

On this platform the URL names both the project and the workspace, and gcloud prints the access token that goes in the `Authorization` header:

```bash
curl https://claude.googleapis.com/v1/projects/$ANTHROPIC_GOOGLE_CLOUD_PROJECT/locations/global/workspaces/$ANTHROPIC_GOOGLE_CLOUD_WORKSPACE_ID/invoke/v1/deployment_runs/$DEPLOYMENT_RUN_ID \
    -H 'anthropic-version: 2026-10-21' \
    -H 'anthropic-beta: managed-agents-2026-04-01' \
    -H "Authorization: Bearer $(gcloud auth application-default print-access-token)"
```

## The response

Here are three nested objects from the example 200 body, with the other fields omitted:

```json
{
  "agent": {
    "id": "agent_011CZkYqphY8vELVzwCUpqiQ",
    "type": "agent",
    "version": 1
  },
  "error": {
    "message": "message",
    "type": "environment_archived_error"
  },
  "trigger_context": {
    "scheduled_at": "2019-12-27T18:11:19.117Z",
    "type": "schedule"
  }
}
```

## Reading it

**Which agent does the run name?** The `agent` object has three members. Its `id` is `agent_011CZkYqphY8vELVzwCUpqiQ`, its `type` is `"agent"` and its `version` is 1.

**What was the trigger?** Inside `trigger_context`, `type` is `"schedule"`, and `scheduled_at` holds the timestamp `"2019-12-27T18:11:19.117Z"`.

**What error is shown?** The `error` object pairs a `message` with a `type`. In this sample the type is `"environment_archived_error"`, and the message text is only a placeholder.

Each of the three objects has its own `type` member, so the engineer's script addresses them by full path: `agent.type`, `trigger_context.type` and `error.type`.